**Q: My understanding is that MyBills AI uses a mobile number for sign-in and each person sees only their own bills. Have I got that right?**

That's correct on both counts. Users of MyBills AI, the Claude marketplace plugin that checks household bills in India, sign in with their own mobile number, and each user sees only their own bills. The plugin saves the bills you check for next time and keeps every bill you have paid in your history, with its amount, date and time. It handles electricity, water, piped gas, mobile postpaid and broadband bills.